**Reading enterprise session duration changes in seconds**

When the enterprise account session duration is changed, the Compliance API reports the old and new lengths as numbers of seconds, so a value of 3600 stands for one hour. The earlier length is in `previous_value` and the later one in `current_value`; both fields are optional and nullable. In the response of `GET /v1/compliance/activities`, this change is a `ClaudeOrganizationSettingsUpdated` update whose type, `account_session_duration_seconds`, states the unit.